**An early adopter's temporary exception**

Some Claude Enterprise organizations enabled Inference hooks before a secret was mandatory, and Anthropic's requests to their AI security server, which issues allow or deny verdicts, still arrive with no signature. Such a server may let them in for now, then must start refusing them once the administrator confirms a secret is in place. Every other organization rejects unsigned traffic from the start, connection test included, because the setup flow generates the credential before that test runs. The credential in question, now required to enable the feature, is the signing secret.